A museum's digital team told its cataloguing agent never to overwrite existing captions. After the history was condensed into a summary, that rule was missing.

Anthropic's example summarization prompt `COMPACT_PROMPT`, in "Best practices for computer and browser use with Claude" (May 13, 2026, for the Claude 4.6 family and Claude Opus 4.7), guards against this:

```
CRITICAL: Preserve ALL user instructions verbatim. User instructions are the most
critical element. If they are lost, the agent will deviate from the task.
```

Its User Instructions section must include every "DO NOT", "ALWAYS" and "MUST" instruction, plus corrections or feedback that changed the approach. Before summarizing, the model is told to:

```
1. Extract every user instruction, requirement, and constraint
2. Identify if this is a repeatable workflow (e.g., processing N items)
3. Chronologically trace what actions were taken and what happened
```